A conservation group's policy owner plans one email about the new AI rules and expects half the staff to miss it. Claude Academy's nonprofit tutorial advises communicating more than once: send a note the day Claude invitations go out, repeat it at the next all-staff meeting, ask managers to raise it with their teams, and pin the policy where staff already look.

The note links to the policy and tells staff to use the organization's Claude account instead of personal AI tools for work. It includes the "you said, we decided" paragraph showing how staff input shaped the policy, and it names the policy owner for questions and the support route for problems. A line suggesting staff ask Claude "can I use Claude for this?" belongs only if the Claude for Nonprofits plugin is on; otherwise it is dropped.